**Q: Claude pushes commits fine and I'm not passing `GITHUB_TOKEN` to the action, yet my CI workflow still sits idle. What else is there?**

You've already excluded one cause, since GitHub doesn't start workflows on commits made with the default `GITHUB_TOKEN`. Next, open the CI workflow itself and read its triggers. They have to include the events generated when the Claude Code GitHub Action pushes, for example `push` or `pull_request`. A trigger block covering pull requests looks like this:

```yaml
on:
  pull_request:
    types: [opened, synchronize, ready_for_review, reopened]
```

If none of the events from Claude's pushes appear under `on:` in the CI workflow, add the one you need.